A developer at a market research firm generates long industry reports with Claude from a Java service. Some responses get cut off at a limit, so she wrote glue code that pastes the partial text into a new request and asks for the rest.

Version 3.27.0 of the Anthropic Java SDK (anthropic-sdk-java), released 2026-12-22, added support for resumption and server timeouts. To continue a response that stopped at a limit, she sends the `resumption-2026-10-08` beta and enables `resumption`. The `server_timeout_minutes` parameter sets how long the server works on a request.

The same change affects her refusal handling. In the beta types, `stop_details` became a union, a type that holds one of several variants, so her code has to check its type before reading a refusal's fields.